# Worked example: when Claude Code finds a folder where a file belongs

Priya's repository tracked a file named `f`. While reorganizing, she deleted it and created a folder called `f` with new files inside, without committing the change.

**Pulling a cloud session.** She runs `claude --teleport`, which brings a Claude Code cloud session into her terminal (the `/teleport` command does this too), and chooses the stash option. Claude Code declines:

```text
Error: Nothing was stashed: "f" is now a folder in place of a tracked file or link, and stashing could delete what's in it for good. Commit the change or move the folder somewhere else, then try again.
```

A stash in this state could delete the files within the folder, so Claude Code made none. Her checkout and git index are exactly as she left them. The same refusal applies when the tracked item that the folder replaced was a link.

She has two ways forward: commit the file-to-folder change, or relocate the folder. Wanting to keep the new layout, she commits it and runs the teleport a second time.

**Passing settings.** Later she types a directory path where a file was needed:

```bash
claude --settings ./config
```

Since `./config` is a directory, Claude Code rejects it at startup with an `EISDIR` reason. Other paths that aren't regular files fail too. Had she supplied a device, a FIFO, or a socket, the message would have been `Error: Cannot use settings file (Not a regular file (device, FIFO, or socket))` with the path after it. She points `--settings` at a regular JSON settings file under 2 MiB instead.